**Timeline: one Claude Managed Agents session from creation to its spending cap**

Following a single session in order shows which moment triggers what. The product is Claude Managed Agents (beta, header `managed-agents-2026-04-01`), where a session is an agent instance running inside an environment. The code is for the Python SDK; on Amazon Bedrock it may need changes.

*Moment 1: the create call returns.* The request carried a `budget` but no `initial_events`. The session is now registered, and the agent has done no work. The environment's sandbox, however, has already begun provisioning, because creation is what triggers it.

*Moment 2: nothing has been sent yet.* A session is a state machine that records progress, and events drive the execution. Until a user event arrives, no task runs.

*Moment 3: the task arrives.* The client delegates work with a `user.message` event:

```python
client.beta.sessions.events.send(
    session.id,
    events=[
        {
            "type": "user.message",
            "content": [
                {"type": "text", "text": "List the files in the working directory."}
            ],
        },
    ],
)
```

Placing this event in `initial_events` on the create request would have merged moments 1 and 3 into one call.

*Moment 4: the first tool call.* It does not wait on the sandbox, since provisioning started back at moment 1.

*Moment 5: the running total reaches the cap.* Everything the session consumes is priced at public list rates, and that total is its list cost. Once it reaches `max_list_cost`, the session issues no new model requests. Enforcement happens between requests, so the one that crosses the line finishes, and the final figure can sit a fraction above the cap.

*Moment 6: the stop.* The session pauses and goes idle, reporting the stop reason `budget_reached`.